A high school principal named Tom is writing a proposal for a new timetable with Claude's help. Before he commits an afternoon, he wants to know what happens to each part of the document from start to finish.

Anthropic's doc-coauthoring skill, a set of instructions for Claude kept in the anthropics/skills repository on GitHub, lays this out in Stage 2, Refinement & Structure. Every section of the document passes through six steps in order:

1. Clarifying Questions: Claude asks 5-10 questions about what to include.
2. Brainstorming: Claude lists 5-20 options.
3. Curation: Tom says what to keep, remove or combine.
4. Gap Check: Claude asks whether anything important is missing.
5. Drafting: Claude replaces the placeholder with real text.
6. Iterative Refinement: Claude edits until Tom is satisfied.

The skill applies the same six steps to each section of Tom's proposal.